`/commercial-legal:matter-workspace switch <slug>` sets the active matter in the commercial-legal plugin (anthropics/claude-for-legal). A slug is a matter's lowercase, hyphenated name. The matter-workspace skill works in three steps. First it confirms that `matters/<slug>/matter.md` exists, and if the file is missing it offers `/commercial-legal:matter-workspace new <slug>`. Next it edits one line in the practice-level CLAUDE.md, the plugin's practice profile:

```
Active matter: <slug>
```

Last, it shows the matter.md summary so that the user can confirm they are on the right matter.